**Reference card: the longest, a middle and the shortest model list for keep-tail compaction**

Support for keep-tail compaction, where older turns are summarized and recent turns follow the summary verbatim, depends on the pairing of model and platform. The Messages API offers it in beta (header `compact-2026-09-04`) on the Claude API, Amazon Bedrock, Amazon Bedrock (bedrock-runtime), Claude Platform on AWS, Claude Models on Google Cloud (Google managed), and Microsoft Foundry in both its Anthropic-hosted and Azure-hosted forms. Three of the lists show how wide the range is.

| Family | Claude API | Amazon Bedrock | Microsoft Foundry (hosted on Azure) |
| --- | --- | --- | --- |
| Claude Fable | 5.2, 5.1, 5 | 5.1, 5 | none |
| Claude Mythos | 5.2, 5.1, 5, Preview | 5.1, 5 | none |
| Claude Opus | 5.6, 5.5, 5, 4.8, 4.7, 4.6 | 5.5, 5, 4.8, 4.7 | 5.5, 5, 4.8 |
| Claude Sonnet | 5.6, 5.5, 5, 4.6 | 5.5, 5 | 5.6, 5.5, 5 |
| Claude Haiku | 5.5 | 5.5 | 5.5 |
| Total | 18 | 11 | 7 |

Notes for reading the card:

- The Amazon Bedrock column is the Messages API listing for Amazon Bedrock. The `bedrock-runtime` entry has its own, different list.
- Claude Mythos Preview appears for the Claude API alone. No other platform that offers keep-tail compaction names it.
- The shortest list is not simply a subset of the middle one. Claude Sonnet 5.6 is supported on Azure-hosted Foundry but is absent from the Amazon Bedrock list, while Claude Opus 4.7 is on Amazon Bedrock but absent from Azure-hosted Foundry.
- Microsoft Foundry hosted on Anthropic supports more models than the Azure-hosted column shown here.